**Decision guide: connectors and the forward-looking parts of a manager review**

The `performance-review` skill, part of the human-resources plugin in Anthropic's anthropics/knowledge-work-plugins repository, works standalone with details the user provides. It also has instructions for two kinds of connected tool, each written as a placeholder.

**If you want history and employee details filled in,** the relevant connector is an HRIS (human resources information system), shown as `~~HRIS`. When one is connected, the skill tells Claude to pull earlier review history and goal tracking data, and to pre-populate the employee's details and current role.

**If you want evidence of the work itself,** the relevant connector is a project tracker, shown as `~~project tracker`. When one is connected, Claude is instructed to gather completed work and contributions from the review period and to point to particular tickets and project milestones as evidence.

**If neither is connected,** you supply that context yourself.

Two parts of the skill's manager review template look ahead.

**To set out how someone will grow,** complete the Development Plan table:

```markdown
| Skill | Current | Target | Actions |
|---|---|---|---|
| [Skill] | [Level] | [Level] | [How to get there] |
```

The skill's advice is to make development actionable. "Improve communication" is its example of vague guidance, and "Present at the next team all-hands" is its example of something a person can act on.

**To recommend on pay or level,** complete the Compensation Recommendation. The options are promotion, equity refresh, adjustment or no change, and the template asks for a justification whichever one is chosen.